A Managed Agents session on Claude Platform keeps its conversation history within the context window without any opt-in from the developer. The mechanism responsible is compaction, which replaces older content with a summary and runs permanently in Managed Agents. The `compact_20260112` edit that enables the beta threshold compaction feature is the Messages API's way of opting in, and Managed Agents sessions don't need it.